**Cell detection, spatial analysis and survival analysis in Claude**

Detecting cell types in pathology images automatically, studying the spatial layout of a tumor micro-environment, and checking a hypothesis with cohort-level survival analysis are all tasks that help accelerate and de-risk drug discovery and development. Researchers can carry out these three tasks in Claude, for Research Use Only, with the Owkin connector, which gives Claude access to the Owkin AI agent Pathology Explorer.